The `/kb-article` skill in Anthropic's customer-support plugin matches each formatting device to a kind of content. H2 and H3 headers break an article into scannable sections. Numbered lists hold sequential steps, and bullet lists hold non-sequential items. Bold marks UI element names, key terms, and emphasis. Code blocks contain commands, API calls, error messages, and configuration values. Tables present comparisons, options, or reference data, while callouts or notes carry warnings, tips, and important caveats.